Wonda's safety subagent is a second agent that runs in parallel with Wondr Health's AI coach. At every conversation turn it checks the input and the conversation history for clinical risk, off-topic behavior and escalation triggers. When it fires, it automatically creates a Zendesk ticket containing the risk level and a full conversation summary. Follow-up by a human coach is gated based on severity.